**Strange one: my `mcp_tool` hook in Claude Code calls its tool without any error, yet my prompts get blocked now that `onFailure` is `"block"`. What's failing?**

Probably the tool's answer. An `mcp_tool` hook calls a tool on an MCP server, and it fails when that server isn't connected or the tool returns an error. There is one more case when `"block"` is set on an event such as `PreToolUse` or `UserPromptSubmit`: a non-empty answer counts as a failure too, with two exceptions. The answer is fine if it's `{}`, or if it's JSON that sets a hook output field other than `reason`.

A plain-text reply, or JSON that sets only `reason`, therefore blocks. On `mcp_tool` hooks, `onFailure` requires Claude Code v2.1.328 or later.